**I capped spending with `--max-cost-usd` and now a few run scores look off. Can I still chart them next to the rest?**

Check `cases[].arms.with[].skippedPaidGraders` first. In the JSON result from Claude Code's `claude plugin eval`, that field is `true` when the cost ceiling caused the run's judge graders to be skipped. Judge graders are the checks that call a second model to assess Claude's reply. A run that skipped them has a score that isn't comparable, so keep it out of any trend you chart, along with documents marked `partial: true`. The ceiling set by `--max-cost-usd` applies to the list-price cost estimate, not to plan usage.